Usage credit requests is a toggle that controls whether members can submit requests for usage credits, the paid usage beyond a seat's included limit. On seat-based Claude Enterprise plans, members send such requests through the "Request usage credits" link when they hit their limit. An organization owner who toggles the setting off prevents users from submitting these requests.